Routes without docs are one sign that a project could use generated OpenAPI specs and endpoint documentation. Anthropic's claude-code-setup plugin also looks for Express routes or FastAPI paths (REST endpoints), `.graphql` files (a GraphQL schema), and an `openapi.yaml` or `swagger.json` already in place. When any of these turns up, the plugin's claude-automation-recommender skill proposes a subagent, a specialized Claude instance that works in parallel, set to the sonnet model and equipped with Read, Write, Grep and Glob. That template is called api-documenter.